**I'm the platform engineer, and my manager holds the Owner role in claude.ai. We're retiring a Claude Enterprise MCP tunnel together on Friday. How do we split the work, and can we do our parts in parallel?**

Don't work in parallel: each step has to be finished before the next begins. There are four:

1. Remove the connectors. Your manager does this in claude.ai.
2. Stop the tunnel stack. You run the commands.
3. Archive the tunnel. Your manager does this in claude.ai.
4. Delete the stored credentials. You run the commands.

The claude.ai steps need an Owner, meaning the Owner or Primary Owner role. Your commands must run on every install of the stack, so three installs means stopping three and clearing credentials on three. Removal is permanent.